**Models to enable for self-hosted sessions on your cloud account**

Three kinds of model need enabling in your cloud account when a Claude Code self-hosted environment (public beta on Team and Enterprise plans) uses Amazon Bedrock or Google Cloud's Agent Platform: the models your developers can choose, the background model, and the classifier model that auto mode uses. On Amazon Bedrock, each of them must also be allowed in your policy. When the account doesn't serve one of them, a session can fail on a message with an error that names the model.